The Anthropic SDK for Rust divides its work among these directories:

- `src/resources/` has a handle per resource, with its methods.
- `src/types/` mirrors it, holding each method's params and the models.
- `src/dispatch/` is the one request loop, covering headers, retries, deadlines, redirects and error mapping. Every method goes through it.
- `src/transport/` is the seam to the HTTP client and the timer.

The crate builds without reqwest and tokio, so nothing outside the `reqwest` and `rt-tokio` features names them.